**Matching loop autonomy to the developer's attention**

How much supervision an eval improvement loop gets depends on one choice. A developer who wants a fixed batch, say five rounds and then a report, types that number and decides afterward whether to go on. Another who wants control over each change is asked again after every report. A third lets the loop run until gains flatten, the recommended path. In `/claude-api hillclimb` for Claude apps, these are "N rounds", "one round at a time" and "until plateau". Each fixes both when work stops and when the user hears back; in between, the loop proceeds on its own.